**File-only scanner, fully fixed, no settings touched. Why hasn't the Inference hooks breaker reset itself?**

Check whether your scanner answers prompts. In Claude Enterprise Inference hooks, the circuit breaker stops all checks after sustained failures of your AI security server, and Anthropic then tests for recovery with a background request, starting 3 minutes after the trip. That test request is a prompt, even when your server handles only file checks (beta).

A server that rejects or ignores prompts never returns the valid verdict that automatic reset needs, so the breaker stays tripped while the tests continue. Have the server respond to prompts with a valid allow or deny. To restore enforcement right now, turn **Enforce verdicts** back on, which resets the breaker.